A message is half drafted: a developer at a pet-boarding marketplace wants an apparently unused certificate entry removed, having checked it against one cluster. The company's Claude Enterprise MCP tunnel also has an install on a second cluster that nobody has examined.

Two things need settling before it is sent. The request to revoke a certificate authority (CA) goes to an Owner, which means an Owner or Primary Owner. It should also wait until you have printed the CA fingerprint for each install and matched those 64 hexadecimal characters under **Certificates** on the tunnel's page.

One cluster's fingerprint says nothing about the other. If the second install still uses the revoked CA, its requests fail immediately, until an Owner adds the CA again or you replace it. On a release before 3.0.0, ask your Anthropic account team for the fingerprint and revoke no certificate until then.